An administrator who wants to break down Claude for Excel, PowerPoint, Word, and Outlook activity by client can do so from the turn's root span, `agent.query`, in the organization's own OpenTelemetry collector. The values `PC`, `Mac`, `OfficeOnline`, `iOS`, `Android`, and `Universal` belong to `office.platform`, and the Office build number is recorded in `office.version`. The Office surface, written as `sheet`, `doc`, `slide`, or `mail`, is in `agent.surface`. The model chosen for the session is in `agent.selected_model`, and the letter `m`, which stands for Microsoft, is the value of `agent.vendor`.